**Q: Xcode is installed, the simulators are there, Claude Desktop is current, and my prompt clearly asks for the iOS Simulator. The pane still won't open on my work Mac, where the company manages Claude Code. What's left?**

Organization policy is the next thing to check. When an organization manages Claude Code, the simulator tools may be disabled by policy, and that can keep the iOS Simulator pane in Claude Code Desktop (public beta on macOS) from opening. If an Owner turned off simulators, ask them to turn the **Mobile simulators** toggle back on, then quit and reopen Claude Desktop. Separately from policy, the pane isn't available in Enterprise organizations with a HIPAA configuration enabled or with a third-party provider.